**Does self-hosting keep Claude Code cloud sessions away from Anthropic's API?**

Conversations and code context still go to Anthropic's API for processing when an organization self-hosts the environment for its cloud sessions. Routing to a self-hosted environment changes the infrastructure that a cloud session runs on, which would otherwise be managed by Anthropic. In the Code tab of Claude Desktop, the session type in which Claude Code processes code on the user's own machine is the local session.